A warehouse-software company has already committed to a non-Claude model for carrying out its multi-step stock reconciliation jobs, and that choice is fixed. A developer wonders whether a strong Claude model can still help without running up the cost.

Teams of models usually lose to one strong model at the right effort in an eval-driven cost search, but this case is a documented exception: the executor, the model doing the work, is constrained to be cheap or non-Claude. It deserves a task-shape preflight, a check made before investing in a team design.

The shape that can pay is narrow. The strong Claude model makes one plan call up front, the executor follows that plan, and there is zero interaction between them mid-run. No check-ins or consultations are added later. The payoff is possible, not guaranteed, so the developer measures cost and score on the company's eval.